Python SDK workers on self-hosted sandboxes in Claude Managed Agents (beta) have a tool call limit that fires after 325 seconds. That limit serves as the backstop, meaning the last fallback, for calls to a wrapped MCP server that hang. It matters when the MCP client was given no timeout: in that case the hung call becomes an error tool result only when the 325-second limit is reached.